The `page` parameter of `GET /v1/sessions` in Claude Managed Agents could move in either direction as of June 30, 2026. The endpoint, which lists sessions, began returning a `prev_page` cursor alongside `next_page`. A cursor is a value that marks a position in the paginated list. Passing the `prev_page` value as `page` returned the caller to the previous page of sessions.